`client.beta.agents.create` in the Python SDK builds a minimal Claude Managed Agents agent from a `name`, a `model` and a `tools` list. This example names the agent "Coding Assistant", uses `claude-opus-5-6`, and attaches the `agent_toolset_20260401` toolset with the `auto` permission policy and both web tools turned off.

```python
agent = client.beta.agents.create(
    name="Coding Assistant",
    model="claude-opus-5-6",
    tools=[
        {
            "type": "agent_toolset_20260401",
            "default_config": {"enabled": True, "permission_policy": {"type": "auto"}},
            "configs": [
                {"name": "web_fetch", "enabled": False},
                {"name": "web_search", "enabled": False},
            ],
        },
    ],
)
```